**I assigned the required app role after our self-hosted Claude Managed Agents server was already running with `supplier: azure`, and nothing changed. Shouldn't it apply right away?**

It doesn't apply immediately. The `azure` credential supplier gets Microsoft Entra ID tokens for a model gateway that checks them against its own app registration. The token is issued to the server's own Azure identity, which you set up the same way as for Microsoft Entra ID authentication with the Microsoft Foundry provider.

A role assigned to that identity later takes effect only once the server obtains another token. For that reason, when the gateway's registration requires an app role, assign the role to the server's identity first and start the server afterward.